**Q: So I've added retrieved examples to my Claude ticket classifier and it's good, but a few borderline billing tickets are still wrong. What should I try next?**

Try chain-of-thought (CoT) prompting, which asks Claude to "think out loud" before it makes the classification decision. The Claude Cookbook guide "Classification with Claude", built on Claude Haiku 5.5, adds it at exactly this stage: when edge cases stay ambiguous after retrieval-augmented generation (RAG) has supplied similar examples.

Explicit reasoning helps catch subtle distinctions that direct classification can miss. "I have a question about my bill" is a Billing Inquiry, while "This charge seems wrong" is a Billing Dispute. Telling them apart depends on intent and tone, which benefit from step-by-step analysis. In the guide's test, CoT raised accuracy from 94% to 97%, although Billing Inquiries recall stayed at 0.67.